# Questions and answers: restoring a self-hosted Claude Managed Agents database

**How does a team get self-hosted Claude Managed Agents?**
It asks its Anthropic account team. If you are a member of a Claude Console organization that has access already, sign in and switch to that organization.

**Do pauses survive a restore?**
Those made after the backup do not, and neither do later forced stops, archives, or deletes. Sandboxes must not start until you have redone them.

**What do I need on hand?**
You need an administrator's credential, plus a terminal set up as it would be for pausing an agent.

**We deploy with Argo CD. Does that matter?**
It does. Automated sync can undo your edits and bring stopped components back up, so switch it off before the restore. Re-enable it only when everything runs again and the tool's source agrees with what is deployed.

**No server would start, so we never listed the paused agents. What now?**
Read the agent list after the restore and note entries in `pausing` or `paused` status. Because it omits pauses newer than the backup, pause every agent, including archived ones. Unpause an unnoted agent only when you're certain it wasn't paused beforehand. Teams that did get the list simply pause the agents they noted.

**When can applications reconnect?**
They stay stopped during re-pausing, as do workers. After workers and sandboxes start, test a session with an unpaused agent, and start the applications if it can run a command. Creators of the scheduled deployments that you paused then unpause the ones they want, and Files API users run `cma-server files audit` to find files whose contents are gone.

**Are writes made after the backup lost?**
The database with the `_upgraded` suffix still has them until you drop it.